HTTPS, reverse proxy pathing and the CSP/CORS configuration (Content Security Policy and Cross-Origin Resource Sharing) are what to examine when a Zoom Cobrowse integration runs locally yet breaks in production. Browser privacy and cookie settings, along with the reconnection window, are what to examine when refreshing the page drops the session. The Cobrowse 5-Minute Preflight Runbook in the Zoom plugin for Claude gives both in its Fast Decision Tree.